Before switching models, a team should revisit its user-facing progress indicators, its streaming setup, and its client timeouts if the destination is Claude Fable 5. The adjustment belongs before the migration because turns get longer by default. Hours of autonomous running are possible, and many minutes can pass on a single hard request when effort is set higher. Teams adjusting to Claude Fable 5 encounter these longer turns as one of the largest shifts.